A freelance contractor clones client repositories often. One client's `.claude/settings.json` allows Claude to rerun blocked commands outside the sandbox, and she wants her own stricter preference to win without editing the client's file.

In Claude Code, the key involved is `sandbox.allowUnsandboxedCommands`. It can appear in any settings file: user (`~/.claude/settings.json`), project (`.claude/settings.json`), local (`.claude/settings.local.json`), or managed settings deployed by an organization. A `false` in user settings, in `--settings`, or in managed settings overrides a project's `true`. The user-settings override requires Claude Code v2.1.285 or later, so she confirms that her version qualifies and puts this in `~/.claude/settings.json`:

```json
{
  "sandbox": {
    "allowUnsandboxedCommands": false
  }
}
```

With that value in effect, Claude Code ignores the `dangerouslyDisableSandbox` parameter that Claude would otherwise use to retry a command outside the sandbox.